A two-person team making a wine-pairing app tests prompts in two places: by hand on their laptops, and in an automated pipeline that runs each night. Both developers have signed in to the `ant` CLI with `ant auth login`, and they wonder whether that sign-in covers raw HTTP calls to the Claude API as well.

On the laptops it does. Credentials from `ant auth login` can authenticate requests sent by `curl` or any other HTTP client. The command `ant auth print-credentials --access-token` prints the access token, and the token goes in the `Authorization` header as a bearer token:

```bash
-H "Authorization: Bearer $(ant auth print-credentials --access-token)"
```

The nightly pipeline is a different case. It is continuous integration (CI), and the method to use in CI is Workload Identity Federation, so the laptop snippet should not be copied into the pipeline's configuration.